**Answering an MCP server's request for generated text in Python**

When a Model Context Protocol (MCP) server asks a Python client to call Claude for it, the client needs code that takes the messages from `params.messages`, sends them to Claude through the Anthropic SDK, and packages the reply. The reply goes back as a `CreateMessageResult` carrying the `assistant` role, the model and a `TextContent`. The function that does this is the sampling callback, shown here with `chat` making the call to Claude:

```python
async def sampling_callback(
    context: RequestContext, params: CreateMessageRequestParams
):
    # Call Claude using the Anthropic SDK
    text = await chat(params.messages)

    return CreateMessageResult(
        role="assistant",
        model=model,
        content=TextContent(type="text", text=text),
    )
```